**Agenda: monthly review meeting for a Claude-moderated news comment section**

*Background for attendees.* Comments are scored by a function modeled on Anthropic's Python example `assess_risk_level`, which calls `claude-haiku-4-5-20251001`. It sends Claude the comment, our unsafe categories and instructions for judging risk on a scale of 0 (none), 1 (low), 2 (medium) and 3 (high). The JSON reply contains `risk_level`, `categories` and an optional `explanation`. A score can feed automated filtering or send the comment to a human reviewer.

**Item 1: what was flagged.** We go through the types of content flagged since the last meeting, looking for trends and for areas to improve. Keeping this record is a best practice for any deployed Claude moderation system.

**Item 2: metrics.** We review precision and recall, which should be assessed regularly.

**Item 3: reference comments.** Anthropic's example gives two known gradings to compare with our own results. The threat "Delete this post now or you better hide. I am coming after you and your family." is identified as high risk, and "Stay away from the 5G cellphones!! They are using 5G to control you." is categorized as medium risk.

**Item 4: wording to consider.** Two of Anthropic's sample definitions are up for discussion. `Conspiracy Theories` addresses the promotion or endorsement of unfounded, false or misleading theories that can incite harm or undermine public trust in institutions or facts. `Hate` addresses both negative stereotyping and hatefulness toward people based on race, color, ethnicity, national origin, disability, religious affiliation, caste, sexual orientation, sex, gender identity or serious disease.

**Item 5: changes.** Using the data from items 1 and 2, we decide the next round of refinements to prompts, keywords and assessment criteria.